The Sprinto plugin in the Claude marketplace names its listed tools in a single pattern. Each name begins with the lowercase prefix `action__`, which ends in two underscores, and continues with an action name in uppercase. Two examples from the listing:

```
action__ADD_POLICY
action__ADD_VENDORS
```

Words inside the uppercase part are joined with single underscores, as in `action__ADD_CONTROL_TO_AUDIT`.